**Comparing Three Planning Skills in Semrush Skills - Automations.app**

Three skills in the Claude marketplace plugin Semrush Skills - Automations.app have similar names and are easy to confuse: `semrush-keyword-research`, `semrush-keyword-gap` and `semrush-backlink-gap`. Each one plans work around a different Semrush feature, as the plugin's listing describes them.

| Skill | Semrush feature | What it works on | What it does with that material |
|---|---|---|---|
| `semrush-keyword-research` | Keyword Magic Tool | Seed topics and keywords | Filters by intent and relevance, and produces prioritized page opportunities |
| `semrush-keyword-gap` | Keyword Gap | Missing or weak terms | Prioritizes them against relevant organic competitors |
| `semrush-backlink-gap` | Backlink Gap | Referring domains | Manually qualifies the relevant ones, outside automated outreach |

The two keyword skills differ in their starting point. Research begins from seed topics, the initial subjects from which keyword ideas are developed, and ends with a ranked set of page opportunities. Keyword gap work is a comparison: it looks at terms that are missing or weak when measured against relevant organic competitors, meaning rivals in unpaid search results.

What separates the two gap skills is their subject. One ranks search terms, while the other assesses referring domains, the websites that backlinks come from. The description of `semrush-backlink-gap` also attaches conditions to the method. Qualification of domains is manual, and it happens outside automated outreach.